Automated variant generation fails on a CAD model that is not properly parametric, and many real production models fall into that category. A properly parametric model is one built from driving dimensions: alter `wall_thickness`, for example, and the geometry regenerates. This warning comes from design-space-explore, the Claude for Manufacturing skill that generates variants in Autodesk Fusion, which ranks the problem as its single biggest practical risk.